**Why a first request to Claude in Slack can be limited**

An organization that has only just sent Claude Tag its first request can already be told it hit a limit, with nothing set up wrongly. One task sends many API requests in short bursts, and what gets limited is how fast requests arrive at that moment, not how much has been used over time. If Claude's message names a spend limit, the cause is a separate one. The burst case is the API rate limit, reported as "I hit API rate limits".